**Briefing for first-time contributors to the Bedrock edition of Anthropic's Prompt Engineering Interactive Tutorial**

The Bedrock edition is a course on engineering prompts for Claude using Amazon Bedrock, organized as 9 chapters with exercises plus an appendix of more advanced methods. It is kept in the anthropics/courses GitHub repository. Its contributing guidelines (CONTRIBUTING.md) welcome bug reports, new features, corrections and additional documentation, and they ask people to read the document before submitting any issues or pull requests.

**Finding work.** The guidelines recommend the existing issues as a way to find something to contribute. The maintainers say their projects use the default GitHub issue labels by default, which are the tags that sort issues by kind: enhancement, bug, duplicate, help wanted, invalid, question and wontfix. For someone with no task in mind, they name issues labeled 'help wanted' as "a great place to start."

**Conduct.** The code of conduct that the project has adopted is the Amazon Open Source Code of Conduct (https://aws.github.io/code-of-conduct). A Code of Conduct FAQ at https://aws.github.io/code-of-conduct-faq gives more information. Anyone with additional questions or comments can write to opensource-codeofconduct@amazon.com.

**Licensing.** For the project's licensing, the guidelines refer readers to the LICENSE file. A contributor should also expect a request from the maintainers, who write, "We will ask you to confirm the licensing of your contribution."